**A fan-out prompt for Claude Tag**

The fan-out prompt for Claude Tag in Slack turns a list of issues into one thread per issue. Post it in a channel thread together with the list:

```text
@Claude for each of these issues, start a new thread in this channel and fix it there. Open a draft PR in each, and post the links here when the threads are up.
```

The wording sets where the work happens (new threads in this channel), what each thread delivers (a draft pull request), and where the links get reported (the thread where you asked).